Claude for Teachers comes with the K-12 teacher skills from the anthropics/k12-teacher-skills repository already installed. Someone who has a Claude for Teachers account does not need to perform any extra install to use them. In other places, such as Claude Code, the situation differs: the plugin or the skills have to be loaded manually.